Before approving a new add-on for Claude, Devon, the IT administrator at a chain of dental clinics, wants to know whether anyone has confirmed who built it. The clinics' marketing coordinator has requested a plugin that reviews their Google Ads campaigns.

The plugin is Google Ads Optimizer, made by Automations.app. Devon can check the "Developer tier" field on its Claude marketplace page, which reads Verified. The marketplace explains the label in one sentence: "Verified plugins come from developers whose identity Anthropic has verified."

That sentence is about the developer's identity. For this plugin it tells Devon that Anthropic has verified the identity of its developer, and the "Made by" field names Automations.app. Devon can note both the Verified tier and the maker's name in the approval record.